A product strategist at a medtech firm wants to know what comparable trials and FDA guidance exist for a new catheter before anyone commits to writing a whole study document.

Research Only Mode, option 1 in the clinical-trial-protocol skill from Anthropic's `anthropics/healthcare` repository, fits this request. In that mode the skill tells Claude to run only Steps 0-1. Step 0 collects the device or drug information, and Step 1 finds similar trials, FDA guidance and published protocols. After Step 1, Claude reads the waypoint files, where the skill stores its saved analysis, and writes a formatted markdown summary to `waypoints/research_summary.md`. It then displays a completion message with the key findings and offers to continue to the full protocol or exit. The strategist can stop with the summary or carry on.